**Giving Claude a reason when an MCP task ends without a result**

When Claude Code passes Claude only `Task failed` or `Task was cancelled by the server`, the Model Context Protocol (MCP) server supplied no explanation in its `tasks/get` response. To explain an error, fill in `message` in the top-level `error` object `{ code, message, data }` that the tasks extension requires, and Claude Code uses `statusMessage` only when that message is absent. To explain a cancellation, send `statusMessage`. The first path applies to the status `failed` and the second to the status `cancelled`.